**What a back end needs before it can read user profile usage**

To pull per-customer usage into its own systems, a Linked billing app (Claude Platform OAuth, beta) first has to obtain administrative access to the API. It could use an Admin API key, or it could use an OAuth access token scoped to `org:admin`. Each counts as an Admin API credential, which is what calls to the Usage and Cost Analytics API must be made with.